A property-management platform wants each building to get its own nightly agent run that summarizes maintenance requests. The plan is one recurring job per building, and the sales team expects 1,400 buildings by the end of the year.

The recurring job maps onto a scheduled deployment in Claude Managed Agents, a beta feature (header `managed-agents-2026-04-01`) in which each cron firing creates an agent session autonomously. The plan runs into a limit, though: an organization can have at most 1000 scheduled deployments. The count is per organization, so all 1,400 buildings would draw on the same allowance, along with any other scheduled deployments that the company runs. One deployment per building works up to 1000. To go beyond that number, the developer contacts Anthropic support and asks for more, which is worth doing before the building count nears the maximum.